A beekeeping-supply co-op wants a hive-health assistant on AWS. The developer's whiteboard has three boxes: the assistant's definition, one run per hive inspection, and notes that carry over from season to season. She has started sketching her own database tables and request dictionaries for all three.

Claude Managed Agents, available in beta on Amazon Bedrock, covers those boxes directly. On Amazon Bedrock the SDK supports three of its resources: agents, sessions and memory stores. In Python they are `client.beta.agents`, `client.beta.sessions` and `client.beta.memory_stores`.

She also doesn't need to guess at the request dictionaries. Each of the three resources has its own parameter types, and those types show the fields of each request. For creating an agent, the type is `BedrockAgentCreateParams`. Opening that type tells her which fields the request that defines the hive assistant accepts.